Start at `low` effort if your Claude API application ran without up-front thinking and is heading to a model where that can't be done. Low effort limits the extra latency and cost that constant thinking can bring. The old `"between_tools"` setting has to go as well: it draws a 400 "not supported for this model" error, whose text recommends `"thinking.type.adaptive"` with `"output_config.effort"` set to `"low"`. Claude Sonnet 5.6, where thinking is always on, is such a model.